Calls to `tracking.example.com` and `north.depot.example.com` authenticate correctly for a waste collection firm, but calls to plain `example.com` arrive with no key. The developer had entered one wildcard and expected it to cover everything.

This is how `allowed_hosts` behaves on a credential in a Claude Tag Bundle. The field lists the hosts that receive the stored secret. An exact entry such as `api.example.com` matches that single host. A wildcard entry, `*.example.com`, matches all hosts beneath `example.com` however deeply nested, and excludes `example.com` itself. To reach both, list both:

```json
{"allowed_hosts": ["example.com", "*.example.com"]}
```

An update replaces the whole list, and since this one makes the credential match new requests, it must include the secret too. The Claude Tag API is in beta and available only to Claude Enterprise organizations.